**The managed tier of Claude Code settings**

Claude Code arranges its settings in a hierarchy, and the highest tier belongs to administrators. Two kinds of configuration share that tier. Server-managed settings, available on Claude for Teams and Claude for Enterprise, are edited on claude.ai and delivered from Anthropic's servers. Endpoint-managed settings are deployed to devices through MDM profiles, registry policies or managed settings files.

A key set in this tier takes precedence over the same key in a user's own settings files or in a `--settings` value, apart from a set of defined exceptions to managed settings precedence. Permission allow rules behave differently from simple overrides: a user's allow rules merge with the administrator's, unless the administrator locks the list.

The tier also has an internal order, in which server-managed settings rank above endpoint-managed settings. By default, Claude Code selects one managed source by rank and reads keys from it, with certain per-key exceptions. An organization that wants every source to apply can compose the managed sources instead.

Two groups of keys depend on where they are placed. The first is the managed-only keys, a handful that includes permission and plugin controls. While most keys work in any scope, Claude Code reads these from managed settings alone and they do nothing in user or project files. The second group is narrower: settings restricted to OS-level policy sources, for example `policyHelper` and `wslInheritsWindowsSettings`, which server-managed settings don't honor and which must arrive through MDM or a system `managed-settings.json` file. Selection by rank matters here, since a `policyHelper` deployed by those means runs only if its own source is the selected one.